When a support agent gives a strange answer, the engineer responsible for it usually wants to retrace how it got there. One such engineer, maintaining an internal helpdesk bot, asked whether he could watch each step in the monitoring software his team already uses. On the Claude Platform, he can send OpenTelemetry (OTel) traces to any OTel tool and follow each step his agents take. This works for Claude Managed Agents, the Messages API, and Anthropic SDKs. Managed Agents and the Messages API need a destination added in the Claude Console, while the SDKs export traces automatically. Anthropic announced the capability on October 14, 2026, as a public beta.